# How to Replay a Stored Messages Request with the Anthropic Go SDK

Suppose a service keeps Claude API requests as JSON in a database, or receives them from middleware, and must turn them back into `MessageNewParams`. Unmarshaling alone is not enough. Types with `Param` in the name are meant for outgoing requests, and while they marshal correctly, their support for round-trip deserialization is incomplete. A decode followed by an encode can silently drop keys the struct doesn't define, unknown variants of most unions, and explicit nulls on fields that aren't a `param.Opt[T]`.

**Before you start.** `param.SetJSON` requires SDK v1.20.0 or later. Import its package:

```go
import "github.com/anthropics/anthropic-sdk-go/v2/packages/param"
```

**Steps.** With the stored JSON bytes in `b`:

1. Call `UnmarshalJSON` so that the struct's fields are populated and your code can read them.
2. Call `param.SetJSON` to attach the original bytes.

```go
var params anthropic.MessageNewParams
if err := params.UnmarshalJSON(b); err != nil {
	panic(err)
}
param.SetJSON(b, &params)

b2, _ := json.Marshal(params)
fmt.Println(string(b) == string(b2)) // true
```

**What the second call changes.** From this point the SDK sends the attached JSON rather than the body fields of the `MessageNewParams` struct. Assigning a new `MaxTokens` afterward, for instance, leaves the outgoing body as it was stored. Treat the populated fields as a view for reading.

**Why not `param.Override`?** The function `param.Override[T](any)` substitutes a custom value for a struct and is more general. For restoring stored parameters, `param.SetJSON` is the preferred choice, because the call needs no explicit type parameter and states the round-trip purpose clearly.